**Troubleshooting: a Claude Fable 5.2 agent appears silent during a long turn**

**Symptom.** The interface shows nothing while the agent runs one tool call after another.

**Two possible causes.** Claude Fable 5.2 sometimes writes little user-facing text across a long run of tool calls, and it may make its first call without announcing what it plans to do. The other possibility is that the model is writing updates your client never shows. Check that one first.

**Why updates go missing.** On Claude Fable 5.2, the notes written between tool calls, covering what the model found and what it is doing next, are returned as progress-update `thinking` blocks. At the default `thinking.display` value of `"omitted"`, the text of those blocks is empty. A client that renders only `text` blocks therefore has nothing to put on screen.

**Fix.** Change the display setting, then render the non-empty `thinking` blocks that arrive between tool calls.

| Setting | What you receive | Status |
|---|---|---|
| `display: "updates"` | A short summary of each update | Beta, needs the `thinking-display-updates-2026-08-18` header |
| `display: "summarized"` | The updates along with summarized reasoning | |

**A different problem to rule out.** If the turn has actually ended with work remaining, display settings aren't the cause. Claude Fable 5.2 sometimes finishes a turn early on long, multistep tasks by listing leftover steps, offering to go on, or stopping at something like a timeout. That is more common at `low` and `medium` effort, and it is addressed through system prompt text about finishing work.

**Priority.** Frequent updates matter most in interactive settings.